Anthropic is the party to contact when a Claude Console organization needs custom rate limits, monthly invoicing, or hands-on support for the Claude API. Any one of the three is reason to get in touch for further information. The ordinary way to start using the API is to purchase prepaid usage credits, and these three needs are the cases where reaching out to Anthropic is the next step.